`"error"` is one of the two values that `thinking.block_binding.prefix_mismatch_behavior` accepts in the Claude Messages API (beta header `thinking-binding-controls-2026-08-01`); the other is `"drop_block"`. On models with preserved thinking, such as Claude Fable 5.2 or Claude Haiku 5.5, each thinking block's `signature` records the system prompt, tools and messages that preceded it. Under `"error"`, replaying a block whose record no longer matches gets a 400, issued before the model generates anything. Submitting the same body again returns the same rejection.

```json
"thinking": {"type": "adaptive", "block_binding": {"prefix_mismatch_behavior": "error"}}
```